`is_subjective` is a required boolean in the claude-for-manufacturing NCR (nonconformance report) contract, and its job is to keep an opinion labelled. A finding such as "surface looks wrong" is captured as observed and then flagged, because no measurable requirement was cited. The consuming skill, `root-cause-capa`, cannot run a computed pattern check against a subjective finding and needs to know that before trying.